Latency, message sizes, resource usage, and operation timing are the things to measure or log under performance tracking in a Model Context Protocol (MCP) integration. Stack traces, error context, error patterns, and recovery belong to error handling. Timestamps, request IDs, context, and a consistent format make up structured logging. Together, these three practices form the recommended MCP logging strategy.